"Don't bother looking, we never hooked anything up," a solo advisor types as he asks for a drift check on a client's accounts. He may be wrong, and the portfolio-rebalance-review skill in Anthropic's Claude for Financial Advisors plugin allows for that. It says an advisor's statement that a system isn't connected, or that none is, doesn't settle the matter, since advisors often don't remember what they connected.

The skill tells Claude to look for every system's tools first, in its tool list and, where the session offers it, through a `ToolSearch` by the system's own name. Only after looking may Claude name any system as not connected. When it does, it reports the gap as what it found, not as what the advisor told it. If the search turns up working tools, Claude is told to use them.